Coinbase held several collaborative sessions with the Anthropic team before releasing its conversational AI system, according to Anthropic's case study. In them, Coinbase walked Anthropic through its system architecture and shared the prompts used in its AI chain. Anthropic responded with feedback, best practices, and tips for optimizing Claude prompts, and Coinbase incorporated these into its implementation. Anthropic also shared examples of its own complex internal prompts, which inspired Coinbase to structure its instructions to Claude more effectively.